Claude Cowork plugins for financial services package many of the skills that colleagues across Anthropic's CFO organization use, according to Alice Fong's May 2026 article on Anthropic's finance team. One of her examples comes from finance and strategy. Analysts there build interactive forecasting and cohort dashboards themselves from a prompt, with no SQL or engineering involvement needed. A daily revenue and metrics digest also lands in leadership's Slack at 7 am.